AI agents are exposed to threats of their own, unlike those that traditional IT deals with. That is the claim Anthropic makes, and the framework it names for handling these threats is Zero Trust. The argument opens "From principles to practice", the final part of Anthropic's guide "Zero Trust for AI Agents", in these words: "Agents face unique threats, different from traditional IT. Zero Trust provides the framework to address them."